**Lecture notes: the shape of `MessageCreateParams` in the Claude API C# SDK**

Settings on a Claude request live at different depths, and knowing the depth avoids most guesswork in Anthropic's C# SDK.

**Directly on the request.** Fast mode is a top-level switch, sent through the non-beta `client.Messages.Create`:

```csharp
await client.Messages.Create(new MessageCreateParams {
    Model = "claude-opus-5-5", MaxTokens = 4096,
    Speed = Speed.Fast,
    Messages = [new UserMessageParam { Content = "Name three rivers." }],
});
```

**One level down.** Effort is not a sibling of `Speed`. It is nested in `OutputConfig`, and the enum value needs no wrapper thanks to the implicit conversion on `ApiEnum<string, Effort>`:

```csharp
OutputConfig = new OutputConfig { Effort = Effort.High },
```

**At several depths.** `CacheControl`, which requests prompt caching, appears on a text block, on a tool definition (`Tool.CacheControl`) and on the request as a whole (`MessageCreateParams.CacheControl`).

**A property with two shapes.** `System` has the nullable union type `MessageCreateParamsSystem?`, so it takes either a `string` or a `List<TextBlockParam>`. The list form gives a long system prompt a block on which to place its own cache marker:

```csharp
System = new List<TextBlockParam> {
    new() { Text = longSystemPrompt, CacheControl = new CacheControlEphemeral() },
},
```

Students tend to slip twice on that form. Some search for a `SystemTextBlockParam`, which the SDK does not define; the element type is the plain `TextBlockParam`. Others write an array literal, but the implicit conversion to the union works only from the concrete `List<TextBlockParam>` type.